A research technician has run the download script for a practice protein-design project and is checking the folder against the file list. Everything is there except one alignment file, and she suspects that the download failed.

Nothing failed. In the Binder Gauntlet sample of Anthropic's life-sciences repository, `target/Q9NZQ7.a3m` is built by the user, and `fetch-sample.sh` does not fetch it. The file is a multiple-sequence alignment for the design construct, the IgV domain of human PD-L1, and serves as target-side input to alignment-based structure predictors. She needs it only if one of her predictors uses an alignment for the target side. In that case she builds it with that predictor's own alignment tooling before the Claude session begins. The README calls this "the one step that may need the network."